A user who holds the session id of one Agentforce session, for example an Agent Session UUID, may ask to have that session traced, inspected, summarized or described. Requests of this kind are the intended trigger for a skill that returns a Data Cloud 360° view of the one session. The skill is `agentforce-d360-analyze`, part of the Agentforce ADLC plugin in the Claude marketplace.